A tutoring app lets each student connect outside tools. The developer wants one container per student for those logins, plus a way to trace the container back to a row in her own users table.

Claude Managed Agents (beta) calls this container a vault: the collection of credentials associated with one end user. She gives it a `display_name` and can add optional `metadata` holding her internal user ID. With the Python SDK:

```python
vault = client.beta.vaults.create(
    display_name="Alice",
    metadata={"external_user_id": "usr_abc123"},
)
print(vault.id)  # "vlt_01ABC..."
```

The call returns the full vault record. It contains `type` set to `"vault"`, an `id` such as `vlt_01ABC...`, the `display_name` and `metadata` she sent, and the fields `created_at`, `updated_at` and `archived_at` (`null` in a newly created record).